**My `group_by` already has five dimensions. I assume adding a tag would be a sixth and get rejected?**

Tags are counted separately. In Claude Platform's usage and cost analytics API (beta), neither project tags (`tags.claude_project[<key>]`) nor chat and session tags (`tags.claude_apps[<key>]`) count toward the limit of five dimensions in `group_by`. `claude_project_id` does count toward it.

The two kinds of tag share one cap of five tags instead, so three project tags leave room for two chat tags, not five. Watch the other grouping limits as well: once `group_by` has another dimension such as `model`, a request that groups by tag needs `time_bucket_width` of `1d` or not set, a range of at most 3 days, and an `ending_at`. Breaking a limit returns a `400` error.